**Q: What effort levels exist for adaptive thinking, and what does turning it up cost me?**

Adaptive thinking lets Claude decide how much to reason before acting, and an effort level controls how deep that reasoning goes. Anthropic's May 13, 2026 article "Best practices for computer and browser use with Claude" lists five levels: low, medium, high, xhigh (with Claude Opus 4.7), and max.

Raising the level gives more reasoning per action. The price is more output tokens, higher latency, and higher cost. The article's example for Claude Sonnet 4.6 sets the level through two arguments to `client.beta.messages.create`:

```python
thinking={"type": "adaptive"},
output_config={"effort": "medium"},
```